A logistics company runs a route-planning service that calls the Claude API. Its platform team bought a commercial product that gives every service a cryptographic identity, and the developer wonders whether that identity can be used with Anthropic, or whether only the open-source tooling counts.

The deciding question is whether the product conforms to SPIFFE, the CNCF standard for issuing identity to workloads. SPIRE is the open-source reference implementation of that standard, and several commercial products issue SPIFFE-conformant identities too. Anthropic's Workload Identity Federation (WIF) lets SPIFFE workloads authenticate to the Claude API, and it federates with any implementation that emits OIDC-compatible JWT-SVIDs, which are signed JSON Web Tokens carrying a workload's identity.

The developer should confirm that the product issues such tokens and populates the `iss` and `iat` claims that Anthropic requires. The SPIFFE project site lists commercial implementations.